Four common single-company tasks map to Skills in Anthropic's financial services plugins for Claude, usable once the plugins are added. To produce a one-page company profile, use `/one-pager [company]`. For a post-earnings update report, supply both the company and the quarter with `/earnings [company] [quarter]`. A DCF (discounted cash flow) valuation model comes from `/dcf [company]`, and a comparable company analysis comes from `/comps [company]`.